Below is an `org_security_control_attestation_updated` activity from the Activity Feed of Anthropic's Compliance API. It records a person attesting a Security posture control that had no attestation. The `actor` is a `user_actor`, `action` is `attested`, and `status` shows the value Accepted risk.

```json
{
  "id": "activity_01Hq7ZtYc4Vb2NmKx8RsPd3W",
  "type": "org_security_control_attestation_updated",
  "created_at": "2026-10-20T15:04:00.220114Z",
  "organization_id": "org_01JuY4bkwkH1x4PodBJaWmh2",
  "organization_uuid": "91012d09-e48b-438e-a489-1bebfd8fa6f9",
  "actor": {
    "type": "user_actor",
    "email_address": "priya@example.com",
    "user_id": "user_01WxYzAbCdEfGhJkMnPqRsTu",
    "ip_address": "192.0.2.34",
    "user_agent": "Mozilla/5.0..."
  },
  "control": "directory_sync_enabled",
  "action": "attested",
  "status": "accepted_risk"
}
```